**Connector categories of the HR plugin**

The HR plugin in Anthropic's knowledge-work-plugins repository defines seven connector categories. Each has a placeholder that plugin files use for whatever tool the user connects in that category. They are ATS, meaning applicant tracking system (`~~ATS`); calendar (`~~calendar`); chat (`~~chat`); email (`~~email`); HRIS, meaning human resources information system (`~~HRIS`); knowledge base (`~~knowledge base`); and compensation data (`~~compensation data`).